**Q: I've taught kindergarten for years, and I'd expect a purely oral blending lesson to cite RF.2, not RF.3. Does the `k12-lesson-plan-creation` skill agree?**

It does. The skill's ELA reference, in Anthropic's k12-teacher-skills repository, says the cited standard must match the skill taught. A hearing/blending lesson that is oral, with no print, cites the phonological-awareness standard family, for example RF.2. A decoding/spelling lesson cites phonics, RF.3. The reference adds a firm limit: a lesson whose scope says "oral identification only" never carries a decode-words standard. RF here refers to the Foundational Skills standards, which in K–2 lead to the Phonics/Decoding lesson type.